Seven steps take a small business's recent activity from raw inputs to a report for the owner. New call transcripts, completed calendar events and mail exchanged with external contacts since the last run are collected, matched to a contact and a deal, and logged. Structured fields are then extracted and updates proposed, quiet deals are found and given a drafted next touch, the next-step queue is refreshed, and whatever needs the owner is reported. This sequence is one run of standing mode, the scheduled sweep of the crm-autopilot skill in Anthropic's small-business plugin.